`jsUrl` and `wasmUrl` are the first two arguments of `prober.startToDiagnose`, the Zoom Probe SDK method that runs a network diagnostic. Both are optional. The first points to a custom hosted prober.js, and the second points to a custom hosted prober.wasm loader. In the Comprehensive Network Diagnostic Pattern example from the Zoom plugin in Anthropic's knowledge-work-plugins repository, each is set to an empty string:

```javascript
const jsUrl = "";   // optional custom hosted prober.js
const wasmUrl = ""; // optional custom hosted prober.wasm loader
```